# Decision Guide: Choosing a Practice Setting in litigation-legal

During setup, the `/cold-start-interview` skill of Anthropic's litigation-legal plugin (repository anthropics/claude-for-legal) asks, "Which best describes where you're practicing?" The answer refines the escalation and supervision language in the practice profile, the `CLAUDE.md` file the interview writes. There are nine options, and they lead to four kinds of follow-up.

**You practice alone (option 1) or in a small firm of 2–10 (option 2) without hierarchy.** Questions about the authority ladder are reframed as "when do you call in outside counsel or a colleague for a second opinion." Escalation here means consulting someone rather than routing a decision for approval.

**You work at a midsize firm (3), at a large firm / Am Law (4), in-house in a company legal department (5), or in government (6).** Expect the full set of questions: escalation chain, authority ladder and the internal-contacts table.

**You work in legal aid (7) or a clinic (8).** The interview turns to a supervision model, covering the supervising attorney of record, the sign-off chain and review-queue mechanics.

**You choose Other (9).** You give a one-sentence description, and the closest branch is used.

**Your practice fits none of the categories.** The skill names international arbitration, public international law, amicus-only work, academic consulting, pro bono panels, tribal court, military justice and maritime practice as examples. It tells Claude to invite a description in your own words (what you do, for whom, in which jurisdictions and forums, and what the work looks like), to skip or adapt questions that do not apply, and to build the profile from that description. Claude is also told to flag which template fields were filled, adapted or left empty. The skill's stated reason: "A profile built from a forced fit is worse than a sparse profile built from what's actually true."